**Manual** is the **Permission mode** to select in Claude's message box when you want to approve each change Claude makes through the Google Calendar connector, such as adding or deleting an event. The option can also read **Manually approve**. Not every message box has the Permission mode setting. In Claude for iOS and Android, select **+** to find it. Check it before asking for a change, along with the connector's **Tool permissions**.